A preserved-thinking measurement replay resends captured production requests to the Claude Messages API to see which `thinking` blocks no longer match their conversation. The check compares a prefix made of `system`, `tools` and `messages`, so these three go out exactly as captured. Changes are limited to fields outside that prefix: the beta header `thinking-binding-controls-2026-08-01`, `block_binding`, `max_tokens`, `stream`, `tool_choice` and the thinking configuration.